**Checklist, please: what has to be decided before comparing latency changes on an eval for a Claude API workload?**

Five decision rules, all fixed before any comparison in a measured latency search:

1. **The wait and the percentile:** which delay you're shortening and at which percentile you read it.
2. **What clears the quality bar:** the test, written with its number.
3. **The cost limit per task.**
4. **What counts as a difference in seconds:** the test that says one configuration (a combination of model, effort and thinking) is really faster than another.
5. **How a tie is settled** when that test can't separate two configurations.

Run your current setup twice over the same tasks first. The noise between those two runs supplies the numbers that the rules need.